**Covering `httpx`-patching mocks and instrumentation on `anthropic` 1.x**

Test suites built on `respx`, `pytest-httpx` or `vcrpy`, and services instrumented with OpenTelemetry or Sentry, rely on tools that patch `httpx`. Version 1.x of the `anthropic` Python SDK sends its requests through `httpx2`, the maintained fork of `httpx`, so those tools need to be accounted for during an upgrade from 0.x. A single call placed first in the application's entry point covers them, and it can also stand in for changing each `httpx` import by hand. That call is `alias_httpx()`:

```python
import httpx2
httpx2.alias_httpx()  # before the rest of the entry point
```